Registration-free onboarding lets Claude clients use an MCP connector's authorization server without being registered first, by way of a Client ID Metadata Document (CIMD). Claude looks for CIMD support in the RFC 8414 metadata that it fetches after reading `authorization_servers`. That metadata is published at the RFC 8414 well-known path, which in the lazy-authentication example is `/.well-known/oauth-authorization-server`. A developer who swaps the example's issuer for a real one and still wants this onboarding needs the new issuer's metadata to keep this line:

```ts
client_id_metadata_document_supported: true,
```